`Tool execution failed` and `Timeout error` are common error messages in the Python tutorial client for the Model Context Protocol (MCP), and each has its own remedy. After `Tool execution failed`, verify that the environment variables the tool requires are set. After `Timeout error`, consider raising `read_timeout_seconds` on the `Client`, the class that the tutorial imports from the Python MCP SDK's `mcp` package.